**How `isLocalDevMcpEnabled` affects plugins in Claude Desktop on 3P**

`isLocalDevMcpEnabled` set to `false` does more in Claude Desktop on third-party (3P) than block adding local MCP servers in Settings. It also stops the local MCP servers inside user-added plugins and marketplace plugins, unless Claude Code's own managed settings take precedence over the app's restrictions. One exception applies: Code sessions can still start the servers of plugins that the organization requires or installs automatically. The key leaves these plugins' hooks running, along with their language servers in Code sessions, and both of those run programs on the device.